# Joining Claude Tag data on channel and workspace IDs

Two kinds of record in the Claude Tag API (beta, Claude Enterprise only) refer to Slack channels and workspaces with the same field names: `slack_channel_id` and `slack_workspace_id`.

The first kind is a Bundle target. A Bundle is a named set of access, and its targets are its attachments to channels and workspaces. The Python SDK lists them from the Bundle's `capp_` ID and fetches further pages automatically during iteration:

```python
import anthropic

client = anthropic.Anthropic()

targets = client.beta.organization.claude_tag.bundles.targets.list(
    "capp_011CZkZjLP1cWxj5EtMmdgbq"
)

for target in targets:
    print(f"{target.id}: {target.type}")
```

The underlying response holds a `data` array and a `next_page` field. One item looks like this:

```json
{
  "type": "slack_workspace",
  "id": "btgt_011CZkZuMc3dVk7xQpGw9StZ1CZkZxRe6gTk9uNyVs4adJ",
  "slack_workspace_id": "slws_011CZkZnWa7xPc3uJfZe5LgT",
  "created_at": "2026-09-12T08:17:02Z"
}
```

An item of type `slack_channel` carries `slack_channel_id` in place of `slack_workspace_id`. The workspace item above applies to that workspace's channels as well.

The second kind is an entry in a channel's `sources` object, which says where each setting's value came from. A `slack_workspace` source names its workspace in `slack_workspace_id`, and a `slack_channel` source names its channel in `slack_channel_id`. An `slws_` ID seen in both places tells you that one workspace supplies a setting and also holds a Bundle attachment.

Two cautions apply to code that processes these records. The `instructions` entry in `sources` is a list, since instruction text is joined across levels, so it needs a loop. Targets also give an incomplete picture, because they don't show all of Claude's access.